**I restart my long Claude Code sessions regularly because they stop spawning subagents after 200. Do I still need to?**

Not for that reason, provided you're on version 2.1.224 or later. That Claude Code release, dated August 7, 2026, removed the spawn cap of 200 subagents per session. A subagent is an agent that a session starts to do part of the work, and with the cap gone, long-running sessions no longer refused new ones.

Spawning did not become unlimited in every respect. The 2.1.224 release kept the concurrency and depth limits in force, so you can still run into those. If a session still refuses agents at the 200 mark, check your install with `claude --version`.